**I emailed Anthropic about research credits long ago. Can I try again?**

*Back in early 2024 I contacted Anthropic about free API credits for my alignment work and never heard anything. My project has grown a lot since. Is reapplying allowed, or does the old request still count as my one shot?*

You can apply again. Anthropic substantially revised its External Researcher Access Program in July 2024. Researchers who got in touch before that revision, and those whose initial application was a significant time ago, are welcome to submit a new application. Use the new application form at https://forms.gle/pZYC8f6qYqSKvRWn9 and include any updated information about your research, such as how your project has developed since your first contact.